Retrying a rate-limited Claude API request too early might produce another failure, so the API can state how many seconds to hold off. Only some 429 responses carry that number, and the 429 for the spend cap (the monthly maximum an organization can spend on the API) never carries it. When the value is present, it arrives in the `retry-after` response header.